**Q: A plugin updated while I was working. Are its hooks and MCP server running the new code now?**

Not yet. When a copied plugin updates in the middle of a Claude Code session, four kinds of components keep using the previous version's path: hook commands, monitors, MCP servers, and LSP servers. How you move them depends on the component. Running `/reload-plugins` in the session switches hooks, MCP servers, and LSP servers to the new path. Monitors are the exception, because a reload doesn't move them and they require a session restart. If the plugin includes a monitor that you need on the new version, restart Claude Code.